After a long call, Idris wrote "agreed" beside an item in his notes for a Model Context Protocol (MCP) group. A week later a colleague pointed to a GitHub thread and said nothing had been settled. Idris began keeping his own spreadsheet of what he thinks the project has decided.

This question falls under decision recording, which is in scope for the MCP Governance Working Group. The group defines three things: what counts as a project decision, who ratifies it, and how it is recorded. The recording spans meeting notes, GitHub Discussions, and the SEP record, where SEPs are the proposals that move through MCP's SEP process. Idris can raise the ambiguity in `#governance-wg` or at the group's monthly working session, where community concerns arrive. The Governance Working Group sets this framework, while his own group continues to run its meetings and prioritisation.